A branch manager at a staffing agency already uses Claude for everyday writing, but she wishes it behaved more like a colleague who knows a particular job, her team and her company. She wants to know whether Anthropic has published anything ready-made for that.

Anthropic's GitHub repository anthropics/knowledge-work-plugins holds plugins that turn Claude into a specialist for a user's role, team and company. A plugin here is a bundle of skills, connectors, slash commands and sub-agents for one job function, such as sales, legal or finance.

The plugins are built for Claude Cowork, where the user sets the goal and Claude delivers finished work. They are also compatible with Claude Code, so a colleague of hers who works there can use the same collection. In Cowork she installs them from claude.com/plugins.